A crowdfunding platform for community gardens is written in Ruby, and its lone developer wants Claude to help organizers polish their campaign pitches. He needs a gem to add and a short test script to confirm the setup.

The Anthropic Ruby SDK is the Claude Platform client for this stack. The gem is called `anthropic`:

```bash
bundle add anthropic
```

After `require "anthropic"`, he builds a client with `Anthropic::Client.new` and calls the Messages API through `client.messages.create`. The constant `Anthropic::Model::CLAUDE_OPUS_5_6` selects Claude Opus 5.6, the limit is written `max_tokens`, and each message is a hash with `role` and `content`.

```ruby
require "anthropic"

client = Anthropic::Client.new
message = client.messages.create(
  model: Anthropic::Model::CLAUDE_OPUS_5_6,
  max_tokens: 1024,
  messages: [{ role: "user", content: "Hello, Claude" }]
)
puts(message.content)
```

Claude's answer comes back in `message.content`. For the real feature, the organizer's draft pitch becomes the `content` of the user message.